The channel's notes are the only memory Claude Tag has in a Slack Connect channel, which is a channel your Slack workspace shares with another company. Claude can read those notes and change them at the request of anyone it answers in the channel, and that includes the other company's people. Workspace notes are out of reach there: Claude can neither read them nor save to them.